**Q: I maintain wrappers around several Claude SDKs. Python's `"speed": None` on a fallback entry was easy. What are the equivalents in Java, PHP, Go, Rust and C#?**

A: Each of those five SDKs has its own form for a null `speed` on a refusal fallback entry:

| SDK | Form |
| --- | --- |
| Java | `.speed(Optional.empty())` |
| PHP | `BetaFallbackParam::with(model: $model)->withSpeed(null)` |
| Go | `ExtraFields: map[string]any{"speed": nil}` |
| Rust | `Nullable::Null` |
| C# | `new BetaFallbackParam(model) { Speed = null }` |

Go sends the null through `ExtraFields`, Java passes an empty `Optional`, and Rust uses the `Nullable::Null` value. In server-side fallback, null gives standard speed with the `server-side-fallback-2026-07-01` beta and counts as not set with `server-side-fallback-2026-06-01`.